A support engineer named Tomasz gets tickets that say only "the call was choppy", and he wants one log entry showing whether sound or picture was failing, and in which direction. In the Zoom plugin for Claude, the Windows Meeting SDK example class `QualityMonitor` has a `CheckQuality()` method that gathers four readings for the local user. Passing `true` asks about what is being sent, and `false` asks about what is being received.

```cpp
ConnectionQuality videoSend = m_meetingService->GetVideoConnQuality(true);
ConnectionQuality videoRecv = m_meetingService->GetVideoConnQuality(false);
ConnectionQuality audioSend = m_meetingService->GetAudioConnQuality(true);
ConnectionQuality audioRecv = m_meetingService->GetAudioConnQuality(false);
```

Here `m_meetingService` is the class's stored `IMeetingService*`. The method then logs all four values under the heading `=== Connection Quality ===`. It does not check screen share quality. For complaints about a shared screen, Tomasz would add calls to `GetSharingConnQuality(true)` and `GetSharingConnQuality(false)`.